"VERIFICATION PASSED - Ready for Task 5" appears only when a chart set contains all four mandatory charts and has between 25 and 35 charts in total. A missing mandatory file, a count below 25 or a count above 35 each leads instead to "VERIFICATION FAILED - Review missing charts". Both messages come from `verify_charts()`, the Python function that Step 6 of Task 4 (Chart Generation) runs in Anthropic's initiating-coverage skill, in the financial-services repository's equity-research plugin. With `chart_files` as the list of chart PNGs, the condition is:

```python
all_mandatory_present and 25 <= len(chart_files) <= 35
```